A skipped step, poorly tuned criteria or the wrong output format may only show up once a custom Claude skill is run on actual work. The fix is to describe the problem to Claude, which can revise the plugin that contains the skill; the revised version then has to be saved again by the user. Some gaps can be caught sooner by reading the files Claude generated. This cycle of use, feedback and saving again is how a Claude plugin gets refined.